Swapping Claude Haiku 4.5 (`claude-haiku-4-5-20251001`) for its successor changes what an unconfigured Messages API request does. On the older model, omitting `thinking` yields no thinking, and turning it on requires manual extended thinking with a token budget. On Claude Haiku 5.5 (`claude-haiku-5-5`), the same omission yields adaptive thinking, in which the model chooses when and how much to think. Keeping thinking off after the swap takes the `disabled` type, with effort no higher than `high`:

```json
{
  "model": "claude-haiku-5-5",
  "max_tokens": 1024,
  "thinking": {"type": "disabled"},
  "output_config": {"effort": "low"},
  "messages": [{"role": "user", "content": "Extract the order number."}]
}
```